# Decision guide: built-in server or remote template in Claude Desktop on 3P

An administrator of Claude Desktop on a third-party (3P) deployment meets two separate lists in the **Add server** menu of the in-app configuration window: built-in servers and remote templates. Both lead to MCP connectors, and Microsoft 365 is available in both forms, so the difference matters.

**Choose a built-in server when you want nothing to host.** The server's code is already bundled in Claude Desktop. A `managedMcpServers` entry switches it on and the app runs it, with no installation or hosting on the organization's side.

**Choose a remote template when the server runs outside the app.** The Box template and the Microsoft 365 remote connector template do one thing: they pre-fill the form for an external server.

**Consider the path that requests take.** A built-in server runs as a local process on each user's device and contacts the data provider from there, so data and tokens do not cross Anthropic's infrastructure. The results still enter the conversation once Claude reads them, and the conversation is sent to your inference provider. The local process describes where the provider is called from; it does not keep the content that Claude reads out of inference.

**Plan for the search key if you choose built-in web search.** The `websearch` server searches through Brave, Tavily, Exa or an endpoint that you host. Users never sign in to it. The administrator provides the search key instead, by means of a helper script, so that script belongs in the rollout plan alongside the `managedMcpServers` entry.